Soon after his employer moved Claude Desktop from a cloud provider to Claude Enterprise, Sam notices that a starred Code session he last touched two months ago has vanished, with no warning. His organization has the HIPAA configuration applied.

Under that configuration, Claude Desktop deletes migrated chats, tasks, and Code sessions inactive for more than `cleanupPeriodDays` days, which defaults to 30. Starring doesn't protect an item, and users get no message. The clock differs by type. Chats and tasks count inactive days from the migration. Code sessions count from their last activity in Claude (third-party), the app on the cloud provider, so a session already idle that long is removed at the first check after migrating. That is what happened to Sam. Only the Claude Enterprise copy was deleted, and the Claude (third-party) data on his computer is untouched.